The Admin API is the exception to the workspace-header rule on Claude Platform on AWS: its requests don't require `anthropic-workspace-id`, the header that identifies which workspace a request targets. Inference and resource requests do require it. That group includes calls to the Messages API, the Models API, the Files API and the Claude Managed Agents endpoints.